**How do I pick between the certificate options for a Claude Enterprise MCP tunnel?**

The tunnel's proxy needs a server certificate from a trusted certificate authority (CA). Go through the three options in order and take the first that fits:

1. **Your own server certificate:** Use it when the CA key must stay out of the deployment. You create a dedicated CA, and you issue and renew the certificate.
2. **Your own CA:** Use it when the deployment can't have a setup token or access to `api.anthropic.com`. You create the CA, and its key is in the deployment.
3. **Setup token:** Use it when neither of the others fits. The CA key is in the deployment.

Only the first option keeps the CA key outside the deployment. Once you've chosen, tell the Owner whether a setup token is needed.